The ip-legal takedown skill in Anthropic's claude-for-legal repository explains what US Copyright Office registration does and does not control. According to the skill, registration is not required in order to send a DMCA takedown notice. It is, however, required to file suit on a US work. Timing matters as well: the skill says that whether registration came before the infringement controls statutory damages and fees. The skill asks for the registration number and date, if any, in Step 1 of its send mode.